To check a trial site's conduct, a monitor looks at whether serious adverse events reached the sponsor and the institutional review board (IRB) within required timeframes, verifies drug/device accountability records, and identifies protocol deviations. Signed consents and eligibility are verified for a sample of participants, and data are reviewed for completeness and quality. The monitor also reviews regulatory documents: IRB approval, informed consent forms, the CV of the principal investigator, training documentation and the delegation log. Together with source data verification, these make up the Monitoring Activities in Section 10.7 of the clinical-trial-protocol skill in Anthropic's anthropics/healthcare repository.